**Q: IT pushed `isDesktopExtensionEnabled` = `true` to our machines a while ago. I assume "Block all desktop extensions" overrides that?**

It doesn't. **Block all desktop extensions** is the beta Enterprise control for Claude Desktop 4.29.0 or later, and on a computer where the `isDesktopExtensionEnabled` device key is already set, the key decides whether extensions work. That holds even when its value is `true`, so your block won't stop extensions on those machines. The extension directory is handled separately: under the block it stays hidden unless a second device key, `isDesktopExtensionDirectoryEnabled`, is also set to `true`. Device keys are settings installed on a computer by a device management tool, so ask your IT administrator which ones are deployed before you count on the block.